# How to receive Zoom transcripts in an Express app with `@zoom/rtms`

These steps follow the RTMS SDK quickstart in the partner-built Zoom plugin from `anthropics/knowledge-work-plugins`. The `@zoom/rtms` SDK receives RTMS media from Zoom after a webhook event reports that a stream has started.

**1. Check Node.js.** The SDK needs version 20.3.0 or later, and 24 LTS is the recommended release. Upgrading is also the quickstart's fix for a segmentation fault. Install with `npm install @zoom/rtms express`.

**2. Set the environment.** Only the client ID and client secret are required. The webhook server port and endpoint path are optional, and three more variables control logging: level (error, warn, info, debug, trace), format (progressive or json) and whether logging is enabled.

```bash
# Required
ZM_RTMS_CLIENT=your_client_id
ZM_RTMS_SECRET=your_client_secret

# Optional
ZM_RTMS_PORT=8080
ZM_RTMS_PATH=/webhook

# Logging
ZM_RTMS_LOG_LEVEL=info
ZM_RTMS_LOG_FORMAT=progressive
ZM_RTMS_LOG_ENABLED=true
```

**3. Mount the SDK's handler.** Enable JSON parsing, then pass your callback and the path to `rtms.createWebhookHandler`.

```javascript
import rtms from "@zoom/rtms";
import express from "express";

const app = express();
app.use(express.json());

const RTMS_EVENTS = ["meeting.rtms_started", "webinar.rtms_started", "session.rtms_started"];

app.post('/webhook', rtms.createWebhookHandler(({ event, payload }) => {
  if (!RTMS_EVENTS.includes(event)) return;

  const client = new rtms.Client();

  client.onTranscriptData((data, timestamp, metadata) => {
    console.log(`${metadata.userName}: ${data.toString('utf8')}`);
  });

  client.join(payload);
}, '/webhook'));

app.listen(3000, () => {
  console.log('Server running on port 3000');
});
```

The callback returns early for anything but the three started events. For a started event it builds a client, registers the transcript callback and joins using the webhook's payload.